**MCP Inspector and self-signed server certificates**

The MCP Inspector fails with a generic fetch error when it connects to an MCP server whose certificate is self-signed or privately issued, `https://localhost` being a common example. Every Inspector client connects from Node. That includes the web client, whose connections come from its backend and not from the browser. Trusting the certificate in your browser therefore does not help. The trust has to be configured for Node, preferably with `NODE_EXTRA_CA_CERTS`.